To check which service accounts belong to a particular Claude Platform workspace, filter the service account list by that workspace. If one is missing, an organization admin can add it, and so can an organization developer who holds Workspace Admin in that workspace. The Workspace Admin role alone is not enough. Both the filter and the **Add to workspace** option are on the Claude Console's Service accounts page, at `platform.claude.com/keys/service-accounts`.